**Create vs. list for federation rules in the Claude API: same URL, different verb?**

Yes, that's right. In the Claude API's beta organization endpoints, both operations use the path `/v1/organizations/federation_rules`, and the HTTP method decides which one you get:

```
POST /v1/organizations/federation_rules
GET /v1/organizations/federation_rules
```

The `POST` call is Create Federation Rule, and the `GET` call is List Federation Rules. Both need an OAuth access token with the `org:admin` scope, which comes from `ant auth login --scope org:admin` or from a workload identity federation rule. Neither one accepts an Admin API key.